**Why can't I choose my own cut point for on-demand compaction?**

*I've built several summarizers, and I usually slice history at an arbitrary index. Why does the Claude API's on-demand compaction beta (`compact-2026-09-04`) want precisely the `messages` of a request I already sent?*

Two conditions on the boundary explain it. The kept turns, meaning the ones you retain verbatim after the summary, must directly follow the summarized messages. Also, the first kept message must not be one that the API would merge into the last summarized message. Merging applies to a message with the same role as that last message, and to a `role: "system"` message.

An arbitrary index might fall between two `user` messages, for example, which makes the first kept message a merge candidate. Use the exact message list of an earlier request as your cut point.